**Who can see what you type into a Claude artifact**

Whether other people see the data you enter into a Claude artifact, an interactive tool made with Claude, depends on a choice by whoever built it. When everyone views the same records, as players do on a leaderboard, the artifact is using shared storage. When each person's records stay private to them, as in a journal, it is using personal storage. Look for shared storage before typing in sensitive information. Artifacts store data on Claude on the web and Claude Desktop for Pro, Max, Ultra, Team, and Enterprise users.